Kenji just set up a new laptop and installed Claude Code, but hasn't entered any account or key yet. His first goal is a weekly job that summarizes merged pull requests in the cloud.

That job is a cloud scheduled task (research preview), created from the CLI with `/schedule`. Because Kenji is fully signed out, with no API key or other credential, and feature-flag fetching is enabled, the command answers:

```
/schedule requires a claude.ai subscription. Run /login to sign in with your claude.ai account.
```

The fix is to run `/login` and sign in with his claude.ai account.

The wording depends on the version. Before Claude Code v2.1.268, a signed-out session showed the message that a Console API key produces: `/schedule is available with Claude for Enterprise — ask your admin about migrating from API-key access`. On those versions, that text could simply mean nobody was signed in.